**Q: Can I store my Anthropic API key or an npm token as a network secret in a Claude Code cloud environment? My program calls the Claude API during tests.**

A network secret won't be sent for either. Anthropic's agent proxy adds network secrets, the API keys and tokens stored on a cloud environment, to requests for the hosts you list, but it never does so for the Anthropic API or certain public package registries. The excluded hosts are:

- `api.anthropic.com`
- `registry.npmjs.org`
- `jsr.io`
- `npm.jsr.io`
- `pypi.org`
- `files.pythonhosted.org`
- `index.crates.io`
- `proxy.golang.org`

An environment variable doesn't solve the first case either: an Anthropic-hosted environment keeps model provider credentials such as `ANTHROPIC_API_KEY` from the commands Claude runs.